**`UnsupportedValueError`, `AnthropicInvalidDataException` and `UnsupportedMCPValueError`**

These three names mark the same failure in different Anthropic SDKs. Each signals that a client-side helper, one of the functions converting Model Context Protocol (MCP) types into Claude API types, received a value the Claude API doesn't support. Go uses `UnsupportedValueError`, Java and C# use `AnthropicInvalidDataException`, and the general name is `UnsupportedMCPValueError`. Possible triggers are unsupported content types, unsupported MIME types and resource links. Go returns the failure as an error value; in the other languages it is thrown.